# Troubleshooting hook output in the TypeScript Agent SDK

Each entry concerns a field of `SyncHookJSONOutput`, the synchronous value a hook returns, or of its event-specific `hookSpecificOutput` object.

**No desktop notification appears from `terminalSequence`.** The Agent SDK ignores this field; only the interactive Claude Code CLI emits the escape sequence on the hook's behalf. In the CLI, check the content as well. BEL and the notification/title OSCs 0, 1, 2, 9, 99 and 777 are allowed (OSC 9 and OSC 777 are desktop-notification examples), and any other content causes the entire value to be dropped.

**The block message repeats the user's prompt.** In a `UserPromptSubmit` hook that returns `decision: "block"`, add `suppressOriginalPrompt: true` to `hookSpecificOutput` to omit the prompt. That object's other optional fields are `additionalContext` and `sessionTitle`.

**`classifierContext` has no effect.** This `PostToolUse` note for the auto mode permission classifier counts only when the hook responds synchronously. Length is another thing to check: the 2000-character cap covers all hooks answering one tool call together, not each separately. Write the note yourself and keep untrusted tool output out of it.

**Displayed text is unchanged after a `MessageDisplay` hook runs.** The hook receives a piece of message text in the input field `delta`. The original is shown when `displayContent` is omitted or equals the delta. Return different text to show it in the delta's place:

```typescript
return {
  hookSpecificOutput: {
    hookEventName: "MessageDisplay",
    displayContent: input.delta.toUpperCase(),
  },
};
```

Here `input` is the hook's `MessageDisplayHookInput`.